Halfway through a browser task with Claude, a volunteer treasurer for a community choir reached a website that asked for a PIN. She knew she could type it somewhere separate from the chat, but she was unsure how it would get from there to the website, and whether she would have to enter it a second time herself.

The browser handles that step. With Claude's secure form for PINs and API keys, announced in the Claude changelog on Dec 18, 2026, she types the PIN into the form, and once she has done so, the browser fills it in on the page. An API key follows the same path.

This holds for the built-in browser in Claude Cowork, Claude in Chrome, and the cloud browser. As of that date, the form was rolling out on Pro, Max, Ultra, and eligible Team and Enterprise plans.